Position, not identity, is how the beta Access Transparency log finds an event when you ask for proof of inclusion. The Compliance API endpoint `GET /v1/compliance/transparency_log/inclusion` cannot search by activity ID, so its `leaf_index` parameter has to carry the event's place in the log. No extra lookup is needed to learn that place: the Activity Feed already delivered it on the event, in the field named `transparency_log_leaf_index`.